The owner of a small pottery-class booking site asks a freelancer how much each proposed fix will cut the Claude API bill. Anthropic's Cost Optimization page, which holds the current measured expectations for cost levers, would not load, and the freelancer half remembers some percentages.

Without the current measured figures, savings are sized in relative buckets with no numbers: this change large, that one moderate, another small. The ranking still tells the owner what to do first, and the report says that the fetch failed. A remembered figure may appear only if no other route is available and the owner still wants a number. In that case it carries the label "unverified - from memory" in every place it shows up, including summaries and tables.